**When should I answer tool calls: on idle, or as they come in?**

Our service answers pending tool calls only after a Claude Managed Agents session goes idle. We're adding async tools and workflow runs, and we host our own sandbox. Does that pattern still hold?

**Answer:** It stops being sufficient. In Claude Managed Agents (beta), when workflow runs are open or the session has async tools, a tool call can be waiting for your answer while the session remains `running`. Answer each call when its event arrives instead of waiting for idle. With async tools, also check `running` sessions on a schedule for waiting calls.

Your self-hosted sandbox adds another kind of wait: an `agent.tool_use` event can be pending because your sandbox has yet to return the tool's result.